# Code review: making a Claude Code plugin installable in chat and Cowork

The author built this Claude plugin for Claude Code and now wants to submit it to the plugin directory for claude.ai chat and Cowork users too. The plugin also bundles a theme and a remote MCP server whose URL contains a `${user_config.*}` reference to an option with no default.

```
release-helper/
  agents/reviewer.md
  hooks/hooks.json
  bin/check-release
```

**Blocking: `bin/check-release`.** Executables in a top-level `bin/` directory load in Claude Code, but chat and Cowork can't install them, and each refuses the whole plugin as a result. While this executable stays there, the plugin is usable in Claude Code alone.

**Needs a decision: the MCP server.** Claude Code loads the server and prompts for the value. Cowork doesn't prompt, and it ignores a server whose referenced option lacks a default. Chat ignores the server because the reference sits in the URL. An `http` or `sse` server with a fixed URL would be usable on all three surfaces.

**Worth telling users: the agent and hooks.** Both `agents/reviewer.md` and `hooks/hooks.json` load in Cowork and Claude Code. Chat skips them unless the conversation has the unified Claude experience.

**Not blocking: the theme.** Themes, like LSP servers, output styles, and `settings`, load only in Claude Code. Chat and Cowork ignore them without rejecting the plugin.

**Before submitting.** The portal displays the supported surfaces ahead of submission, so confirm that chat and Cowork appear. If `hooks/hooks.json` names code under `modules`, that code is a mod, which the directory lists for Claude Code.